Claude for Google Workspace, the beta sidebar for Docs, Sheets, and Slides, writes its changes straight into the open file. Google attributes those edits to the user, so they are listed in File, Version history under the user's name, like any edit made by hand. There are two ways to reverse them: Undo takes back the last change, and version history restores an earlier version of the file.